**In the Python Claude Agent SDK I write `allowed_tools` on the options, so surely it's `disallowed_tools` and `mcp_servers` on `AgentDefinition` too?**

`AgentDefinition` breaks that pattern. Its multi-word field names, such as `disallowedTools` and `mcpServers`, keep their camelCase spelling in Python to match the wire format instead of following the snake_case convention. `ClaudeAgentOptions` does use names like `allowed_tools`, so the two styles can sit side by side in one call:

```python
from claude_agent_sdk import ClaudeAgentOptions, AgentDefinition

options = ClaudeAgentOptions(
    allowed_tools=["Read", "Grep", "Agent"],
    agents={
        "doc-reviewer": AgentDefinition(
            description="Reviews documentation files.",
            prompt="You review documentation.",
            disallowedTools=["mcp__*"],
        )
    },
)
```

The `mcp__*` pattern there removes every MCP tool from that subagent.